Two checks before submission lower the risk of errors in a bulk job for Claude. One is to go through the `model` value of all requests and confirm that each names a model supported for batches. The other is to take a single request with the same structure as the rest and run it synchronously through the Messages API. That single trial is the dry run recommended for the Message Batches API.